CodeWords is a plugin listed in the Claude marketplace at claude.com/marketplace/plugins/codewords. Its listing carries the tagline "Build AI agents and automations by chatting" and offers an "Add to Claude" link, so a user can add the plugin to Claude from that page. The same page gives a short description of the plugin and names the tools it provides.